**Go SDK, Claude API: where do I configure context editing or compaction?**

Both features are in beta, so they go through the beta client. Call `client.Beta.Messages.New` with `anthropic.BetaMessageNewParams` and set its `ContextManagement` field. The field's type is `anthropic.BetaContextManagementConfigParam`, and its `Edits` member is a `[]anthropic.BetaContextManagementConfigEditUnionParam`. Each element is a union that selects one kind of edit, such as compaction or clearing old tool results. This example picks compaction:

```go
params := anthropic.BetaMessageNewParams{
    Model:     "claude-opus-5-6",
    MaxTokens: 16000,
    Betas:     []anthropic.AnthropicBeta{"compact-2026-01-12"},
    ContextManagement: anthropic.BetaContextManagementConfigParam{
        Edits: []anthropic.BetaContextManagementConfigEditUnionParam{
            {OfCompact20260112: &anthropic.BetaCompact20260112EditParam{}},
        },
    },
    Messages: []anthropic.BetaMessageParam{ /* ... */ },
}

resp, err := client.Beta.Messages.New(ctx, params)
```

Match the value in `Betas` to the edit type you choose.